**Q: How locked in are we once Claude Enterprise groups go live? I'd like to tweak things after launch and roll back if needed.**

The group structure itself is low stakes to change: you can add a group, rename one, or change the role attached to it. Treat the mapping with more care. The mapping is the rule that membership in an identity provider (IdP) group grants a role in Claude. Once it's live, changing it changes access for every member it covers. Rolling back isn't a simple undo, either, because reversing the mapping means a second mass change across those same members.